Keeping cache hits on messages across a Claude conversation with a fixed thinking budget depends on leaving that budget unchanged. On Claude Sonnet 4.6, with a cache breakpoint in the first message, two requests at a 4,000-token budget produced a write of 1,370 tokens followed by a read of 1,370. Doubling the budget to 8,000 forced a fresh write of 1,370 with nothing read. Cached tools and system prompts may miss too after such a change to `budget_tokens`, the field used by extended thinking (deprecated).